**Q: Our cloud team made the KMS key and sent me a long string starting with "arn". I'm the Claude Platform admin but don't know AWS. What do I do with it?**

That string is the key's ARN, the identifier Claude Platform needs to add it as a customer-managed encryption key (CMEK). On the Data retention page in the Claude Console:

1. Under **Encryption keys**, click **Add key**.
2. Type a **Display name**, choose **AWS KMS**, and click **Continue**.
3. Have your cloud team confirm that the key policy contains the **Organization ID for the key policy** that the dialog box shows.
4. Paste the ARN into **KMS key ARN** and click **Add**.

After adding it, you still need to verify the key and attach it to a workspace. Attaching is irreversible.